Advisor consultations in Claude Managed Agents (beta) are billed at the advisor model's rates. A consultation is the primary thread's mid-turn request for guidance, and it runs in a separate advisor thread. Its tokens are reported in that thread's usage and are included in the session's totals. Prompt caching on the advisor side happens automatically, and there is nothing to configure for it.